An organization that requires zero data retention on Claude Platform can still let Claude reason before it responds. The reasoning feature is marked eligible, with the caveat that Covered Models are subject to restrictions, so the eligibility is not unconditional. The requests covered are Messages API calls sent to `/v1/messages` that set the field controlling this reasoning. Both the feature and the field go by the same name: thinking, written `thinking` in the request.